Every ten turns, an astronomy club's observing planner runs its own script that condenses earlier nights into a paragraph and swaps it in at the top. The later turns go along untouched, thinking blocks included, and requests begin returning 400 errors.

Claude models with preserved thinking, such as Claude Opus 5.6, check thinking against what came before it. A summary written by your code changes that history, and so does cutting older turns with no summary. Either way the kept turns' thinking becomes invalid.

To go on trimming in your own code, remove the thinking from the kept turns or send `"drop_block"` with the Claude API request. Each further cut invalidates the kept turns' thinking again, so trimming every ten turns is too often: cut rarely and take large steps. To keep recent thinking, let the API write the summary with on-demand compaction, under its conditions for kept thinking.